A developer drafting a prompt for Claude Opus 5.6 in Java can measure its size in input tokens through the Claude API. The request names the model and includes the user message, and the reply exposes the number through `.inputTokens()`, which fits in a `long` variable. In the Claude Java SDK this is the `countTokens` method on `client.messages()`, whose parameter type is `com.anthropic.models.messages.MessageCountTokensParams`.

```java
import com.anthropic.models.messages.MessageCountTokensParams;

MessageCountTokensParams countParams = MessageCountTokensParams.builder()
    .model("claude-opus-5-6")
    .addUserMessage(draftPrompt)
    .build();

long tokens = client.messages().countTokens(countParams).inputTokens();
```